A graduate student on a Mac, who installed Claude Code through npm, recalls an afternoon when every background session she tried failed for a stretch, each time with the same quoted line:

```text
Error: claude native binary not installed.
```

Then it worked again without her touching anything. Her version was older than v2.1.257. Before that release, a macOS npm self-update produced this failure on every start of the background service (the process that hosts background sessions) during the install window. The line means npm was replacing the Claude Code binary and the service ran npm's placeholder instead.

If she meets the message again, she should retry after the install finishes. Should it persist with no install running, she should complete the npm install.